**My Claude API agent runs its file searches through bash, one at a time. They only read. Can I run them in parallel?**

You can once they are dedicated tools. Read-only tools like `glob` and `grep` can be marked parallel-safe in your harness, the code that handles Claude's tool calls. Parallel-safe means the calls can run at the same time.

Routing those searches through bash removes the option. Each bash call reaches the harness as an opaque command string with the same shape for every action, so the harness can't tell a parallel-safe `grep` from a parallel-unsafe `git push`. Unable to distinguish them, it must serialize, running the calls one after another. Promoting the searches to their own tools gives the harness the action-specific hook it needs for scheduling.